**When an old Claude API receipt isn't in the Console**

A finance team might need a Claude API receipt or invoice from long ago and discover that the Console's Invoice history, open to Admin and Billing users, doesn't offer it. Some older documents may not be available in the Console. For help getting access to them, the customer contacts Anthropic's Support team.